`ANTHROPIC_API_KEY` and `VOYAGE_API_KEY` are the two environment variables set during setup in the Claude Cookbook guide "Text to SQL with Claude", published September 23, 2024. The first holds the Claude API key, and the second holds the key for Voyage. The guide's Python code assigns both through `os.environ`, with placeholder strings standing in for the real keys:

```python
import os

os.environ["ANTHROPIC_API_KEY"] = "YOUR_ANTHROPIC_API_KEY"
os.environ["VOYAGE_API_KEY"] = "YOUR_VOYAGE_API_KEY"
```